The 3-statement-model skill in Anthropic's financial-services GitHub repository explains that interest expense makes a three-statement model circular: Interest → Net Income → Cash → Debt Balance → Interest. To handle the loop, the skill says to turn on iterative calculation in Excel through File → Options → Formulas → Enable iterative calculation, set maximum iterations to 100 and maximum change to 0.001, and add a circuit breaker toggle in the Assumptions tab.